**I follow crypto markets and use Claude most days. Is there anything in the Claude marketplace that would let it pull live token prices from an exchange, or is it all delayed data?**

There is a Crypto.com listing in the Claude marketplace, at claude.com/marketplace/plugins/crypto-com, and its data is described as real time. The listing's tagline reads "Real time prices, orders, charts, and more for crypto". According to the listing, it provides real-time price quotes, order books, conversions, candlestick charts and more for cryptocurrency tokens from Crypto.com. You connect it through the "Add to Claude" link on that page, which opens in a new tab.